# The published copy and default access in Claude organizations

Claude Team and Enterprise plans divide the work of distributing a skill or plugin across an organization between two people. The member who built it publishes it, and an Owner decides how everyone receives it. A skill here is a saved pipeline that others can run on their own data, for example an analysis packaged in Claude Science. A plugin groups several skills with the connectors they use.

The member's part is a single action: they open their skill or plugin and select **Publish to org**. The organization's **Publishing** policy must be **Open** or **Requires review**, and under the second setting an Owner approves the request.

The Owner's attention then turns to the *published copy*, listed in **Organization settings > Plugins**. It can be recognized by what it lacks, since it carries no **Member** mark. Organization-wide access is set on this copy.

That setting is called **Default access**. To reach it, the Owner opens the menu at the end of the published copy's row and selects **Default access**. Two options follow, and they differ in how much control members keep. With **Added by default**, members are allowed to turn the skill or plugin off. With **Required**, it is kept on.

Consider a core facility whose staff scientist publishes a plugin for protein structure analysis. The Owner finds the row without the **Member** mark and selects **Default access** from its menu. Because only some groups study proteins, the Owner picks **Added by default**, which leaves the other groups free to switch it off.